Teams that run Claude Code through Amazon Bedrock, Google Cloud, or Microsoft Foundry can let Claude watch logs and status as they change, provided they are on version 2.1.310 or later. The feature that does this is the Monitor tool. According to Anthropic's changelog, both Monitor and plugin monitors now work on all three of those clouds.